A report that spans October and November 2026 can show cost without a model under two labels. Normalizing them in Python keeps charges such as code execution and some flat fees in one group:

```python
if row["model"] == "no-model":
    row["model"] = None
```

The string appears on some rows before November 1, 2026 (UTC) and means the same as `model: null`, which marks unattributed rows when Claude Enterprise Analytics API cost or usage reports are grouped by `model`. Those rows may also carry `context_window: null`. Grouping by `product` has a counterpart, `product: null`, for usage or cost not attributed to a known product.